Short safety bulletins for a ski resort need little polishing, while the season's avalanche training manual needs many passes. The resort's developer notices that both jobs stop revising after the same small number of grading rounds.

That limit comes from `max_iterations`, an optional integer on the `user.define_outcome` event in Claude Managed Agents (beta). The event starts an outcome, a loop in which the agent iterates, a grader scores the work against a rubric, and the agent revises. Left unset, `max_iterations` defaults to 3. The highest allowed value is 20.

```python
{
    "type": "user.define_outcome",
    "description": "Write the avalanche training manual",
    "rubric": {"type": "text", "content": RUBRIC_MD},
    "max_iterations": 12,
}
```

Bulletins can omit the field. The value is a ceiling: the loop ends sooner if the artifact meets the rubric or the work is interrupted.